**A first session with the entity-compliance skill, in sequence**

This is the order of events when a user starts tracking filings with the entity-compliance skill from the corporate-legal plugin in anthropics/claude-for-legal.

**First: the file is created.** Initialise mode ends with Claude generating `~/.claude/plugins/config/claude-for-legal/corporate-legal/entities/compliance-tracker.yaml`, which lists every entity and its calculated filing requirements.

**Second: a summary appears.** The skill specifies this layout:

```
Entity compliance tracker initialized.

Entities: [N]
Total jurisdictions: [N]
Filings tracked: [N]

Status summary:
  ✅ Current:   [N]
  ⏰ Due soon:  [N] (next 90 days)
  🔴 Overdue:   [N]
  ❓ Unknown:   [N] (confirm with registered agent)

Run /corporate-legal:entity-compliance --report to see what's due.
```

**Third: the user runs the report.** The `--report` flag brings up upcoming deadlines and flags overdue items. Its window is the next 90 days unless `--days` is set to 30, 60 or 180; 90 can also be given explicitly. Unknown items come with an instruction to confirm with the registered agent.

**Fourth: a dashboard may be offered.** The skill tells Claude to make this offer when the tracker holds more than about 10 entities, and also whenever the user asks. The dashboard is shaped around three elements: counts of overdue, due soon, filed and unknown filings; counts by good-standing state; and a table of entities that can be sorted and shows jurisdiction, filing type and next due date.